Fatima, an account manager at an agency on the Claude Team plan, wants her own copy of the chats in which she drafted client proposals. A friend with a personal account told her to look under Settings > Privacy, but the button the friend described isn't there. On Claude Team and Enterprise plans, members can run a data export only after an organization Owner or Primary Owner turns on the setting "Allow members to export their own data".

Her next step is to ask an owner whether that setting is on. Once it is, she follows the usual steps on the Claude web app or Claude Desktop: open Settings > Privacy, click "Export data", and download her chats from the link that is emailed to her account's address.